**Briefing: writing standards in the /kb-article skill**

*Subject.* The customer-support plugin, published in Anthropic's knowledge-work-plugins GitHub repository, has a `/kb-article` skill for drafting knowledge base (KB) articles. The skill lists seven KB writing best practices. This briefing covers those about the reader, testing, scope and measurement.

*The reader.* Articles are written for a customer who is frustrated and searching for an answer. For that person the writing should be clear, direct and helpful. Every article should also be findable through search, using the words a customer would type.

*Testing.* Articles are meant to be tested, and the skill gives two ways to do it. The author can follow the steps personally, or someone unfamiliar with the topic can follow them.

*Scope.* The rule for focus is "one problem, one solution." An article that is growing too long should be split.

*Gaps.* Support teams are told to track what is missing from the knowledge base. The skill's definition is that every ticket that could have been a KB article is a content gap.

*Impact.* The skill also asks teams to measure the impact of what has been published. An article that doesn't get traffic, or that doesn't reduce tickets, needs to be improved or retired. In the skill's article lifecycle, a retired article is one that has been removed from the knowledge base.